The side panel of Claude in Chrome, Claude's browser extension, runs as a Claude Cowork session on Pro, Max, Ultra and Team plans. Enterprise plans differ: there the panel becomes a Cowork session only once it has been enabled for the organization. Wherever the Cowork side panel isn't enabled, users have the classic side panel, and the organization's existing settings apply to it without change.